The helpers for JSON outputs in Claude's Python and TypeScript SDKs take nonstandard keywords, those outside JSON Schema such as a custom `x-order`, and move them into `description`. That cleanup doesn't extend to strict tools (`strict: true`) or to raw schemas. Both keep the keywords, most of which return a 400 error from structured outputs, so delete them yourself in those two cases. Some rules and limits are different on Claude 5.5 and earlier models.